Intent, country, volume, Traffic Potential and SERP (search engine results page) fit are the five factors by which Ahrefs keyword clusters are found in the Claude marketplace plugin Ahrefs Skills - Automations.app. Among the plugin's read-only Agent Skills for Ahrefs SEO research, the one that finds these clusters is `ahrefs-keyword-research`.